Two agent jobs on the Claude API look alike but respond differently to one latency lever. The first pulls readings from eighty sensors, with nothing to decide between calls, so a single script written by the model can make every call before the model is sampled again. The second follows a chain of clues, where each query depends on reading the last answer, and it benefits little. A job of just a few small calls also sees little gain, because of a fixed overhead. The lever is programmatic tool calling.